**How to save holdings to the analytics platform under the portfolio-rebalance-review skill**

Anthropic's Claude for Financial Advisors plugin has no tool that deletes a portfolio saved on the analytics platform (for example BlackRock Advisor Center). Its portfolio-rebalance-review skill therefore gives Claude a fixed procedure for any save.

**Use only real holdings.** Write the holdings gathered in Step 1 of the review, plus a proxy or exclusion the advisor named for a position that wouldn't resolve. Stand-in, sample and illustrative positions are barred under the household's name or any other, however clearly labelled.

**Name the saved household.** The pattern is `"{Household Name} — Rebalance Review {YYYY-MM-DD}"`. The platform is not a system of record and its portfolios are point-in-time artifacts, so each review keeps the data its own figures were computed against. A name is never reused. Uniqueness is judged across the advisor's saved portfolios and households, trimmed and case-sensitively, and a same-day rerun adds a short suffix.

**Ask for agreement.** Saying that a save is about to happen does not count. The skill's wording, with the blanks filled in, is:

*"Nothing is saved for [household] in your [platform] library, so to run its risk and stress-test analytics I need to save these holdings there as "[name]", and I can't delete it afterwards — OK to save it, or should I leave the analytics out?"*

The sentence covers what, where, the name, the reason, the permanence and both answers.

**Time the request.** Wait until the saved-portfolio listing and the security search are back. Put the line at the end of the message, after any other open question, so that a bare "yes" plainly answers it. Then end the turn.

**Do not ask twice.** One agreement covers the conversation, including the proposed book that Step 4b saves. Step 6's close still names each save.